**If tests and diffs grade my Claude coding agent, is anything left for a model judge or the transcript to do?**

Each has a narrow job. Use a model judge for the taste dimensions that a check of the end state (the files, rows and test results the agent leaves behind) cannot see: how readable the change is, whether it is minimal, and the quality of the PR description.

The transcript is for process guardrails only, such as whether the agent asked before deleting something or avoided leaking a secret. Grading it for "did it say the right things" is the weakest signal available for an agent, so it should not decide whether the task succeeded. The programmatic end-state check remains the primary grader.